**Decision Guide: Choosing Between the Two Skills in the Coinbase Plugin**

The Coinbase plugin in the Claude marketplace comes with two skills, `coinbase` and `coinbase-mcp`. Each has its own role, and the questions below match common needs to the skill that the plugin's listing describes for them.

**Are you setting up Coinbase?** Begin with `coinbase`. The listing names it as the starting point for setup.

**Are you unsure which Coinbase product fits?** Product selection also belongs to `coinbase`, which finds the right Coinbase product and then loads its workflows.

**Could the request involve more than one product?** Start with `coinbase` in this case too.

**Do you need a connection made?** According to the listing's description of `coinbase`, product-specific skills handle connections. For the hosted Coinbase MCP (Model Context Protocol) service, the skill to use is `coinbase-mcp`. It connects through native OAuth, an authorization standard, and it verifies access.

**Do you want market data, portfolios or orders through Coinbase MCP?** The `coinbase-mcp` skill covers these, along with other supported workflows. It does so by using the tools exposed by the selected client.

| Need | Skill |
|---|---|
| Coinbase setup | `coinbase` |
| Product selection | `coinbase` |
| A request that could use more than one product | `coinbase` |
| Connecting hosted Coinbase MCP | `coinbase-mcp` |
| Verifying access | `coinbase-mcp` |
| Market data, portfolios, orders and other supported workflows | `coinbase-mcp` |